**Moving our Anthropic admin tooling from Python to Go. Beyond capitalizing names, which changes will trip me up?**

Watch for one renamed method and for the typed params. The Admin API call that returns organization info (`GET /v1/organizations/me`) is `client.beta.organization.retrieve()` in the Python SDK, and in the Go SDK it is `client.Beta.Organization.Get(ctx)`.

Python's keyword arguments on list calls turn into param structs whose names follow the pattern `anthropic.BetaOrganizationUserListParams`. The `Limit` field is set through `anthropic.Int(10)`. Python's `client.beta.organization.users.list(limit=10)` thus becomes:

```go
users := client.Beta.Organization.Users.ListAutoPaging(ctx, anthropic.BetaOrganizationUserListParams{Limit: anthropic.Int(10)})
```

`ListAutoPaging` gives you the automatic page fetching that Python's iterator provided. Consume it with `users.Next()` and `users.Current()`, and check `users.Err()` after the loop.